Listing the column names of the cell metadata with `adata.obs.columns` is how Anthropic's Bio-Research plugin tells users to resolve a mistaken batch column name in scvi-tools. The plugin's scvi-tools data preparation reference explains that when the name passed as `batch_key` is wrong for the AnnData object `adata`, the result is a "batch_key not found" error.

```python
print(adata.obs.columns)
```